**How to run a contract renewal through `/vendor-review`**

These steps apply to the `/vendor-review` skill in the Operations plugin of Anthropic's knowledge-work-plugins repository, used when an existing vendor contract comes up for renewal.

1. **Supply the three inputs.** The skill wants the vendor's name, the context and the details. For context, say that this is a renewal decision; the other two options are a new vendor evaluation and a comparison. Details can be contract terms, pricing, a proposal document or current performance data.

2. **State what you pay today.** One of the skill's tips is to include current spend for renewals, because knowing the present figure helps evaluate price changes.

3. **Upload the proposal.** Another tip says that pricing, terms and SLAs (service level agreements) can be extracted from vendor documents.

4. **Check whether a procurement connector is connected.** If one is, the skill pulls current contract terms, spend history and renewal dates, and it compares the pricing against existing vendor agreements.

5. **Read the cost table.** The output template has a license/subscription row noted as per seat, flat or usage-based, an implementation row noted as one-time, and a support/maintenance row noted as included or add-on. Two totals follow, labeled "Total Year 1" and "Total 3-Year".

6. **Take the verdict and the leverage points.** The recommendation is one of three words, Proceed, Negotiate or Pass, and it comes with reasoning. A list of negotiation points follows it, each a point of leverage to raise with the vendor.